**Who is sharing, and how sharing is controlled, in the Zoom Video SDK for Web**

Locking screen sharing is a host action in the Zoom Video SDK for Web, performed with `lockShare(isLocked)`; the share privilege is set separately with `setSharePrivilege(privilege)`. To learn who is sharing, an app reads a numeric user ID from `getActiveShareUserId()` or a `Participant[]` from `getShareUserList()`. The state of a share is one of the strings `'Sharing'`, `'Paused'` or `'End'`, which make up the `ShareStatus` enum returned by `getShareStatus()`. These calls are all on the `Stream` media object.

```typescript
stream.lockShare(isLocked); // host
const sharerId = stream.getActiveShareUserId(); // number
const sharers = stream.getShareUserList();      // Participant[]
const status = stream.getShareStatus();         // ShareStatus
```